**Zoho Sign connector for Claude: which tools does it expose?**

The Claude marketplace listing for the Zoho Sign MCP connector names four tools:

- `ZohoMCP_executeTool`
- `ZohoMCP_getFeatures`
- `ZohoMCP_getSchema`
- `ZohoMCP_listTools`

All four share the `ZohoMCP_` prefix. They are the tools listed for a connector that, according to the same listing, lets AI assistants manage electronic signatures and document signing workflows in natural language, including creating, sending, tracking and managing signature requests, documents and templates in Zoho Sign.